One print shop out of two hundred can't have its Claude credentials renewed, and the catalog-copy tool that serves it logs `invalid_grant`. The shop's owner mentions that their Claude organization seems to be frozen. A support agent proposes disconnecting the shop and starting over.

That is the wrong step if the organization is suspended. With Linked billing on Claude Platform OAuth, which is in beta, a suspension of the customer's organization makes refreshes return `invalid_grant`. The app should stop refreshing that customer, leave them linked, and keep the refresh token, the credential that renews their access token. The token works again once the suspension ends.

The error response doesn't name its cause, so the team needs outside confirmation. [Anthropic support](https://support.claude.com/en/articles/9015913-how-to-get-support) can say whether a suspension is in effect, and so can the team's Anthropic account team if it has one.